Configuration overrides affect the async tools support check in Claude Managed Agents (beta). When a session with async tools is created, the API evaluates the agent's model after any overrides have been applied, so the resulting model is the one that must support async tools. An unsupported result produces a 400 with the code `async_tools_unsupported` and a message containing `does not support async tools`. The advisor's model is outside this check.